**Decision guide: which Brevo skill fits account, data and contact work?**

The Claude marketplace lists a plugin called Brevo Skills – Automations.app, which contains 12 skills for Brevo. Its stated range runs from contact consent, segments and double opt-in through email campaigns, automation and transactional email to testing, reporting and deliverability. When the job concerns the account or its data and not a single message, the marketplace descriptions point to one of three skills.

**Are contacts being brought into Brevo?** Choose `brevo-contacts-and-consent`. It prepares a Brevo contact import or migration, preserves channel consent and blocklists, and validates attribute mappings, meaning the matches between incoming fields and contact attributes.

**Is it unclear what to fix first?** Choose `brevo-account-audit`. Working from Brevo settings and aggregate reports, it prioritizes fixes in five areas:

- consent
- sender authentication
- campaigns
- automation
- transactional email

**Is the question about reporting access or webhooks?** Choose `brevo-api-and-webhook-planning`. It either plans access to Brevo reporting or reviews how webhook data is handled, a webhook being an automatic notification that one system sends to another when an event occurs. The skill does this with approved account scopes, minimal fields and synthetic fixtures, which are made-up test records.

Consent appears in two of these descriptions, in different roles. For `brevo-contacts-and-consent` it is something to preserve while contacts move, and for `brevo-account-audit` it is one of the areas in which fixes are ranked.